# Troubleshooting: two early problems with MCP tunnels in claude.ai

MCP tunnels connect private Model Context Protocol (MCP) servers to claude.ai as custom connectors. The two symptoms below can look like faults but follow from how the feature is designed.

## An Owner cannot find Tunnels in Organization settings

An Owner is a member with the Owner or Primary Owner role. When such a member sees no **Tunnels** entry, check these points:

- **Is the organization on Claude Enterprise?** Tunnels in claude.ai are limited to that plan.
- **Has Anthropic granted access?** Being on Enterprise does not enable tunnels. The organization must first get access, which means asking its Anthropic account team and supplying the organization ID from **Organization settings > Organization and access**. No setting in claude.ai turns the feature on.

The reverse case also occurs. Organizations in the claude.ai research preview already see the **Tunnels** page, yet they still need to ask for access before they upgrade.

## The connector URL cannot be tested with curl or a browser

Suppose an engineer deploys the tunnel stack, the set of containers that runs in the private network, and then points `curl` at `https://docs.abc123.tunnel.anthropic.com/mcp`. This check proves nothing about the tunnel's health, and opening the address in a browser is no better. Requests to a tunnel domain can come only from Claude.

The fix is to change the test. Have an Owner add the URL under **Organization settings > Connectors**, and then use the connector from Claude to make a tool call against the MCP server.